**If EFS ends up storing our prompts, I figured we could change the retention setting later and the copies would disappear. Right? And can we read them?**

Changing settings won't clear them. After your organization gets access to Enterprise Frontier Safeguards (EFS, in beta) on Claude Platform on AWS, any workspace configured to retain data may keep copies of your API requests and responses. That applies whether the data sits in Anthropic-managed storage or in your own bucket. Reconfiguring the workspace or the organization afterward leaves existing copies in place.

Reading a copy is possible in two situations only: you have connected **Safety Case and Transcript storage**, or Anthropic has flagged that copy for your review.